**A preferences report with gaps after January 5, 2027**

An internal report that lists members' saved instructions might show fewer entries than its author expects. If the data comes from Claude Platform, a release dated January 5, 2027 is a possible cause: the saved instructions of some members began to be withheld on that day. The endpoint that changed was the beta user preferences endpoint of the Compliance API.